The tool panel is one of the dev UIs in the computer-use-best-practices demo from Anthropic's claude-quickstarts repository. It lets a user call each of the demo's tools by hand, without the model in the loop. It is started with:

```bash
python -m uvicorn dev_ui.tool_panel.server:app --reload
```

The demo's `first-run` skill, which guides new users, has Claude offer the tool panel as a follow-up after the first task and the trajectory viewer.